A developer at a bicycle repair chain wants his own server to be notified about an Asana project, so that he doesn't have to keep asking Asana for updates.

A webhook gives him that. As the asana-api skill's reference in Anthropic's claude-tag-plugins repository describes it, he calls `POST /webhooks` with `resource` (the gid, or string identifier, of the thing to watch), `target` (his HTTPS URL) and optional `filters`:

```json
{"data": {"resource": "PROJECT_GID", "target": "YOUR_HTTPS_URL"}}
```

His server must be ready to answer, because Asana then sends a handshake `POST` to `target` carrying an `X-Hook-Secret` header. The server confirms the webhook by echoing that header back with status `200`. Later deliveries carry a different header, `X-Hook-Signature`, which is an HMAC-SHA256 of the body.